**Checking whether an organization can manage Plugins by API**

An organization on Claude Platform (Claude Console) has no access to the Claude API calls for managing Plugins, and the same is true of any organization with HIPAA readiness enabled. Access requires being a Claude Enterprise organization. This rule governs the whole Plugins API, so it also decides who may call Delete Plugin, the `DELETE /v1/organizations/plugins/{plugin_id}` request that permanently deletes a Plugin and its versions.